An x value of 926 on an image Claude processed at 924 pixels wide would normalize to more than 1 and map past the right edge of a 1075-pixel-wide original. Points returned by the Claude API can fall slightly outside the image like this. The fix is clamping: bound each coordinate by the resized image's width and height first, and rescale afterward.

```python
resized_w, resized_h = 924, 1307  # 1075x1520 upload, standard-tier model
x, y = 926, 600
x = min(max(x, 0), resized_w)  # 924
y = min(max(y, 0), resized_h)  # 600
```